The technical lead at an online furniture store has to estimate how much code her team must write to connect a back-office assistant to their own store system. They have chosen the merchant agent from Anthropic's repository anthropics/commerce-agents, and she wonders whether the prompts, tools and checks all need rewriting.

They do not. A deployment has two jobs in the `merchant_agent` package, found at `merchant-agent/core`. It implements `MerchantBackend`, the interface in `backend.py` with methods for reading store data and for staging, applying and discarding changes. It also constructs a `MerchantAgentConfig`, the settings object in `config.py`. The rest of the package is consumed as is. Her estimate should still cover business rules, authorization and compliance, which the repository leaves to the deployment.